**How to validate a deck under the pitch-deck skill**

These steps follow Phase 4 of the pitch-deck skill in Anthropic's anthropics/financial-services repository, the phase in which a populated PowerPoint pitch deck is checked and corrected.

**Step 1. Turn the deck into images.** Convert it to PDF, then render the pages as JPEG files:

```bash
soffice --headless --convert-to pdf presentation.pptx
pdftoppm -jpeg -r 150 presentation.pdf slide
```

**Step 2. Inspect each slide image.** The skill's checklist asks whether:

- text is readable against the background;
- tables are real objects, with no `|` or tab separators faking columns;
- charts and tables fill their designated areas;
- bullet formatting is consistent within sections;
- font sizes match across same-level boxes;
- all content stays within slide boundaries;
- placeholder formatting is gone, meaning no large colored boxes with data dumped in;
- a metric is identical on every slide where it appears.

**Step 3. Fix and revalidate, within a limit of three cycles.** In the first cycle, fix all identified issues; in the second, fix what remains; in the third, escalate to the user if problems persist. The skill forbids indefinite cycling because font rendering, complex shape alignment and similar issues may require manual work in PowerPoint.

**Step 4. Report leftovers.** When issues survive three cycles, list each one with its slide number and description, explain what was attempted, and deliver the file with this disclaimer: "The following issues could not be resolved automatically: [list]. Manual review required."

**Step 5. Add the rendering notice.** Every delivery must carry this statement: "This file was validated using LibreOffice. Please review in Microsoft PowerPoint before distribution, as rendering differences may exist."